**How do I see Claude spend per API key?**

*Need cost per key, all traffic on the key, no matter who made the call.*

Group by `api_key_id` on the Claude API's beta Get Cost By Dimension endpoint:

```http
GET /v1/organizations/analytics/cost?starting_at=2026-09-01T00:00:00Z&group_by[]=api_key_id
anthropic-beta: analytics-usage-cost-2026-08-24
```

Each row's `group.api_key_id` is the tagged ID (`apikey_...`) of the key that authenticated the requests, whichever identity `actor` resolves to. Usage attributed to a user or service account still counts under the key that it came through. Grouping by `actor` would not give you this, because an actor resolves to the API key only when no user, service account or federated identity applies. Usage that no API key authenticated has a null `api_key_id`.